# Reading 400, 403 and 503 errors around environment variable credentials

In self-hosted Claude Managed Agents, an environment variable credential gives a sandbox a placeholder, and the egress gateway, a proxy called `cma-egress`, substitutes the real secret in outgoing requests. Three error codes come up with this feature, and each arises at a different moment.

**400 arrives when the credential is created.** The self-hosted server checks rules of its own, and the error names the field that broke one. Two of those rules concern these fields:

| Field | Java, PHP | C#, Go | Requirement |
|---|---|---|---|
| `networking` | `networking` | `Networking` | The type is `limited`. |
| `allowed_hosts` | `allowedHosts` | `AllowedHosts` | Each host also appears in the server's `egress.allowed_hostnames`. |
| `injection_location` | `injectionLocation` | `InjectionLocation` | The field is present and equals `{"header": true}` in JSON. |

A request that omits `injection_location` fails just as one with a different value does.

**403 arrives while an agent works.** The gateway connects only to hosts on the server's allowed hostnames list and turns away any other destination with this code. The list takes exact public hostnames without wildcards, and it has to cover every host that the agent's commands download from, including hosts that need no credential.

**503 on every request concerns the cluster network.** On Kubernetes, the gateway distinguishes one sandbox from another by pod address. When the network rewrites those addresses on the way, as kube-proxy does with `--masquerade-all`, that is the probable cause of uniform `503` responses. The remedy is to let the pods' addresses reach the gateway unchanged.